# Troubleshooting checklist for an embedded Zoom meeting on the web

The Zoom plugin in Anthropic's knowledge-work-plugins repository names five common failure points for a custom web UI built around a real Zoom meeting. They come from its "Custom Meeting UI (Web)" guide, which recommends Meeting SDK Component View for rendering the meeting within a page.

**Wrong SDK.** Check whether the project uses the Video SDK instead of Meeting SDK Component View. The guide says the Video SDK should not be used if the requirement is specifically a Zoom meeting, or if the user expects Meeting SDK auth, meeting numbers, passwords, ZAK/OBF rules or webinar behavior.

**No backend signature generation.** Joining depends on a signature produced by the backend. The guide's example requests it this way and surfaces the HTTP status on failure:

```javascript
const res = await fetch('/api/signature', {
  method: 'POST',
  headers: { 'Content-Type': 'application/json' },
  body: JSON.stringify({ meetingNumber, role: 0 }),
});

if (!res.ok) {
  throw new Error(`signature_fetch_failed:${res.status}`);
}

const { signature, sdkKey } = await res.json();
```

An error beginning `signature_fetch_failed:` means that `/api/signature` returned a response that was not OK.

**Misnamed password field.** Component View's `client.join` call takes `password`. The spelling `passWord` is wrong for this view.

**Missing OBF/ZAK requirements.** This applies to meetings outside the app account.

**Missing SharedArrayBuffer headers.** These matter when higher-end web meeting features are expected.